After an agent finishes editing files and running commands, the transcript of that work is still kept, and it persists up to the point when the developer deletes it. Removing it is therefore an action the developer takes. The resource behind this behavior is the session in Claude Managed Agents (beta), which is stateful and has its endpoint at `/v1/sessions`.